**PDF.net for Claude: an overview**

PDF.net is a plugin in the Claude marketplace, where its tagline reads "Generate and edit pdfs." It connects the pdf.net service to Claude so that a user can edit, generate and organize PDF files from a chat.

The plugin's listing builds its case on a complaint: "Working with PDFs can be slow." It names four sources of friction. People convert a file to Word in order to edit it, switch tools to merge files, pay extra to translate, and dig through folders to find what they need. The listing's answer is that pdf.net "puts all of it in one chat."

Part of that answer is a standing connection to the user's pdf.net library, meaning the collection of files the user keeps with the service. According to the listing, the library connects directly, so documents do not have to be uploaded again each time, and files stay "one message away."

With the library connected, the plugin works on both existing and new documents. For an existing PDF, it edits in place. The listing gives three examples of such edits: changing text, fixing dates and filling forms. It describes this as editing with "no Word roundtrip," that is, without converting the PDF into a Word file, making the change there and converting it back. For a document that does not exist yet, the plugin generates a new PDF from a prompt, and the listing names invoices, contracts and proposals as examples.